**`model_request_failed_error` with no mention of geography. Can I rule geography out?**

*My Claude Managed Agents session with async tools (beta) streamed a `model_request_failed_error`. We did adjust which inference geographies our workspace allows, but the message says nothing about one, so I assume it's unrelated.*

Don't rule it out on that basis. A workspace that doesn't allow the session's inference geography is one cause of `model_request_failed_error`, and the error's message doesn't name the geography. You need to check for yourself whether the workspace still allows the geography of that session.

If it doesn't, allow the geography again, and then send a message to the session. Other failed model requests share this error type, so look at further causes if the geography is allowed.